**What a Claude Science mirror URL cannot contain**

Embedded credentials, a query string and a fragment are all disallowed in the URL an organization enters as a Claude Science package mirror. What remains is an HTTPS address built from the scheme, the host, a port if it is not the default, and the path. The Compliance API shows that address as it was saved. These rules cover two settings, the pip package index mirror and the conda channel mirror, whose changes appear as `claude_science_package_mirror_pip_index_changed` and `claude_science_package_mirror_conda_channel_changed` in `ClaudeOrganizationSettingsUpdated` activities.